**Q: I've connected my email to Claude Duet. Does that mean it sees every new message the second it lands, so I can stop watching my inbox for emergencies?**

No. Claude Duet (research preview), the proactive agent you message like a coworker, doesn't watch your accounts continuously. It checks your connected accounts at set intervals, and between tasks it looks at your connected apps every few hours. An urgent email can arrive in the gap between two checks, and Claude Duet can miss it. When a check does turn up something that needs you, Claude Duet messages you in your main thread. If you're expecting something time-critical, such as a client's same-hour reply, keep an eye on that inbox yourself.